A billing manager whose clinic group is expanding into Oregon keeps searching for the state's Medicaid provider manual and cannot find it. The `STATES.md` checklist in the fraud-detection skill of Anthropic's anthropics/healthcare repository, which logs where each state publishes Medicaid policy, gives the reason: Oregon has no provider manual. Its policy consists of administrative rules, the OAR Chapter 410 divisions, published as HTML on secure.sos.state.or.us.

The checklist shows similar arrangements elsewhere. Oklahoma uses OAC 317 Chapter 30, an HTML tree of about 85 per-specialty Parts, along with a Provider Billing Manual PDF. Kentucky pairs Provider Type Summary PDFs, reached through a sub-page for each provider type, with the 907 KAR regulations in HTML.

For Oregon, the listed starting point is https://www.oregon.gov/oha/HSD/OHP/Pages/Policies.aspx, where curl works when a user agent is set.